**Charm Industrial: how bio-oil carbon removal works and why it is data-heavy**

Charm Industrial is a small carbon removal company based in North America. It uses the Claude Platform, and Anthropic's customer case study about the company places it in the industry category "Beneficial Deployments."

The company's method begins with plants, which capture carbon from the air. Agricultural and forestry residues, such as corn stover and wildfire mitigation thinnings, contain that captured carbon. Charm feeds this biomass into specialized fast pyrolysis machines, called pyrolyzers, which transform it into a stable, carbon-rich bio-oil. The bio-oil is then stored permanently in underground wells overseen by the Environmental Protection Agency.

What Charm sells is a carbon removal credit. Each credit is a verified certificate representing one ton of CO₂ permanently removed from the atmosphere, and the buyers are companies seeking to offset their emissions. Stripe, JP Morgan and Google are among Charm's customers.

Behind each certificate sits a large body of records. According to Anthropic's case study, every ton of carbon removed requires Charm to process tens of thousands of data points, spread across dozens of different systems and hundreds of components. Kevin Niparko, Head of Product at Charm Industrial, described the range this way: "We collect everything from meter readings on our pyrolyzers to truck scale tickets, all of which must be meticulously tracked and verified for carbon credit certification."